**Is there some back-of-envelope math for the noise in a pass-rate eval of a Claude prompt? Statistics isn't my thing.**

Yes. Multiply the number of cases, n, by the number of repetitions per case, R, and take one over the square root: `1/sqrt(n·R)`. In Python:

```python
from math import sqrt

print(1 / sqrt(25 * 2))    # about 0.14, roughly ±14 points
print(1 / sqrt(100 * 2))   # about 0.07, roughly ±7 points
```

The result estimates the noise floor, the half-width of the 95% confidence interval on a paired difference. Notice that going from 25 to 100 cases at 2 reps quadruples the set but only halves the noise. The shortcut is rough and applies to pass rates.